Zoom's meeting summary endpoint returns the AI Companion summary for a meeting, as documented in the Zoom plugin's AI Companion Integration guide. It is called on `https://api.zoom.us` with an access token in an `Authorization: Bearer` header:

```
GET /v2/meetings/{meetingUUID}/meeting_summary
```

Three prerequisites apply: the Meeting Summary feature must be enabled in account settings, the caller needs a Server-to-Server OAuth app with admin scopes, and the meeting must have ended with a summary generated.